**Q: If an attacker got our agent to leak data using our own approved tools, our host monitoring would flag it, wouldn't it?**

Not according to Anthropic's "Zero Trust for AI Agents" guide, which calls this a tool chaining attack. Attackers trick an AI agent into combining legitimate tools in a harmful sequence. The guide's example chains a secure internal CRM tool with an external email tool to exfiltrate customer data that neither tool would expose alone.

Every command in such a chain executes through trusted binaries under valid credentials. Host-centric monitoring therefore sees no malware, and the guide says the misuse goes undetected. That is why it describes tool chaining as a more subtle threat than tool poisoning.